Type I error is the particular concern when a protocol discusses how an interim analysis, if one is done, affects the final efficacy analyses. The same part of the protocol states the method and frequency of endpoint monitoring, defines the halting guidelines specifically, and stays consistent with Section 7, Study Intervention Discontinuation and Participant Discontinuation/Withdrawal. That part is Section 9.4.6 of the FDA clinical protocol template, which the clinical-trial-protocol skill includes in Anthropic's anthropics/healthcare repository.